`issuer`, `authorizationUrl` and `tokenUrl` are string attributes of `inferenceVertexWorkforceOidc`, the object that describes the OpenID Connect provider for Vertex Workforce Identity in Claude Desktop on 3P. Set `issuer`, an HTTPS issuer with OIDC discovery, or set the other two together as HTTPS endpoints, which are used when no issuer is set. Write `issuer` as the discovery URL without `/.well-known/openid-configuration`. Add a trailing slash if the `issuer` value in the discovery document ends with one.